**Which Enterprise users get the Agent SDK credit, and how much?**

*I manage Claude Enterprise for my department and told everyone they'd get a monthly credit for Agent SDK work. Was I right?*

Only partly, because it depends on the kind of Enterprise plan and on the seat. On a usage-based Enterprise plan, the monthly Agent SDK credit is $20. On a seat-based Enterprise plan, Premium seats get $200, while members on Standard seats aren't eligible to claim the credit at all. If your organization is seat-based with a mix of seats, you'll need to correct the message for the Standard seat holders. The credit is available starting June 15, 2026, applies only to Claude Agent SDK usage, and is claimed by each eligible user individually.